Three implemented operations, but Claude is offered the full default set: that mismatch appears after adding tracing to a small browser driver. In the beta browser toolset of Anthropic's Python and TypeScript SDKs, an unimplemented member (browser operation) normally goes to the API as disabled. A subclass such as `TracedBrowser`, which extends the three-member driver `MyBrowser`, loses that behavior by overriding `execute`. The remedy, applied ahead of first use, is an `enabled: false` entry in `configs` for every member the driver lacks.

```typescript
// assuming the driver has no read_page member
const browser = new TracedBrowser(backend, {
  configs: { read_page: { enabled: false } }
});
```